**Kickoff first or stream first? What's the right order for running a Claude Managed Agents session in Python?**

Stream first. For conversational and Outcome shapes, each invocation loads the agent and environment IDs from config or env, then creates a session:

```python
sessions.create(
    agent=AGENT_ID,
    environment_id=ENV_ID,
    async_tools={"type": "enabled"},
    resources=[...],
    vault_ids=[...],
)
```

Next, open the event stream, send the kickoff, and loop. Break on `session.status_terminated`, or on `session.status_idle` with any `stop_reason` other than `requires_action`. One such reason, `budget_reached`, is not terminal: only a budget change or removal resumes that session. Scheduled agents skip this loop, because their deployment is created at setup and there is no per-run kickoff to send.